**Hooks (Claude Agent SDK)**

Hooks are scripts that the Claude Agent SDK executes automatically when certain events occur, among them the moments before (pre) or after (post) specific tool calls. In the Claude Cookbook chief of staff example they are Python scripts. Because hooks run deterministically, they suit validation, audit trails and guardrails such as preventing dangerous operations. The agent keeps enough freedom to accomplish its task while the hooks help ensure it behaves safely.